# Plain JSON schemas in the Claude TypeScript SDK

Structured outputs is the Claude API feature that makes Claude's response follow a JSON schema sent with the request in `output_config.format`. The TypeScript SDK has a helper for schemas written as plain JSON: `jsonSchemaOutputFormat()`, imported from `@anthropic-ai/sdk/helpers/json-schema`. Its result goes to `client.messages.parse()` as the format, Zod does not have to be installed, and the API answers with a response that conforms to the schema.

```typescript
import { jsonSchemaOutputFormat } from "@anthropic-ai/sdk/helpers/json-schema";

const client = new Anthropic();

const response = await client.messages.parse({
  model: "claude-opus-5-6",
  max_tokens: 1024,
  messages: [
    {
      role: "user",
      content: "Extract the contact: John Smith (john@example.com) wants a demo."
    }
  ],
  output_config: {
    format: jsonSchemaOutputFormat({
      type: "object",
      properties: {
        name: { type: "string" },
        email: { type: "string" },
        demo_requested: { type: "boolean" }
      },
      required: ["name", "email", "demo_requested"],
      additionalProperties: false
    } as const)
  }
});

console.log(response.parsed_output);
```

**Typing.** The `as const` after the schema lets TypeScript derive the type of `response.parsed_output` automatically. In this example the type is `{ name: string; email: string; demo_requested: boolean } | null`. A schema that is imported or generated gets no such inference, and `parsed_output` is then `unknown`.

**Transformation.** Before sending, the helper transforms the schema exactly as `zodOutputFormat()`, the SDK's Zod-based helper, does. That is the default. A second argument of `{ transform: false }` turns it off, and the schema goes out as written.

**Validation.** Here the two helpers differ. `zodOutputFormat()` validates the response, and `jsonSchemaOutputFormat()` does not. Some JSON Schema constraints, `minimum` among them, are not supported by the API, so a response that breaks one of them passes through `jsonSchemaOutputFormat()` unnoticed. Code that depends on such a constraint has to check it after `parse()` returns.